**Checking that a GIF meets Slack requirements**

To find out quickly whether a finished GIF is fit for Slack, call `is_slack_ready('my.gif')`. When detailed validation is wanted, a longer call does the job, shown here with `is_emoji` and `verbose` both set to `True`:

```python
passes, info = validate_gif('my.gif', is_emoji=True, verbose=True)
```

Both functions are imported from `core.validators`, a module of the slack-gif-creator skill that Anthropic publishes in its anthropics/skills repository on GitHub.